The quick path of the `cold-start-interview` skill, in the `employment-legal` plugin from anthropics/claude-for-legal, is described as taking 2 minutes. It asks only Part 0 (role, practice setting and integrations) and the jurisdictional footprint, meaning the states and countries with employees. Everything else in the configuration is written with `[DEFAULT]` markers, which gives the user working defaults for termination risk flags, severance posture and handbook policies.